**Why not auto-generate the whole test set from my system prompt? It would save me an afternoon.**

You can synthesize eval inputs for a Claude app by reading its system prompt, tool descriptions, docs and tests, then generating candidates that exercise the flow. It is the lowest-fidelity option, ranked below production logs, bug reports and hand-written examples.

The time saving tends to disappear when you do it cold. Evals synthesized with nothing real to anchor on come out simplistic, and steering them afterwards costs you more than writing cases would have. If synthesis is the source you end up using, supply three to five real examples first and generate variations of those, and make clear to whoever reviews the set that synthesis is the lowest-fidelity source.